**`/compact` in the Claude Desktop Code tab**

Typing `/compact` in a Code tab session of Claude Desktop triggers summarization of the conversation, which frees up context space. The command only moves the step earlier. When a session's context fills up, Claude summarizes the conversation automatically and continues working, whether or not you have typed it.

```
/compact
```